**Showing a readable name for a Bedrock ARN**

An organization that reaches Claude through an Amazon Bedrock provisioned-throughput ARN or application-inference-profile ARN can offer it to users of Claude Desktop on 3P, the third-party inference deployment, by adding the ARN to the `inferenceModels` list. Listed alone, it appears in the model picker as the raw ARN. To have users see a name they can read, the administrator pairs the ARN with a `labelOverride`.